Family historians using a genealogy site paste in typed-up letters and ask Claude about their ancestors. The prompt requests references such as "letter 2, line 14," written into the answer as ordinary text. The developer has added a checker that discards any reference not matching a real letter or line.

With the citations feature of the Claude API, references stop being free-form text that the app must validate. After `citations.enabled=true` is set on each document, the API itself parses the citations into defined response formats and extracts `cited_text`, the quoted passage, directly. Because of this, citations are guaranteed to contain valid pointers to the provided documents.

For letters sent as plain text documents, each pointer consists of a 0-indexed document index plus a 0-indexed character range, which the site can use to display the passage.